The `/pre-meeting` skill in Anthropic's Claude for Financial Advisors plugin changes its reads when the advisor names the custodian as book of record, the system that supplies overlapping figures. A second custodian read carries those shared figures. The portfolio platform's read narrows to performance vs. benchmark, allocation vs. target and drift, and income and fees. It asks for no balances, holdings or household total, not even to reconcile against, and no alts fields. If that platform is also an alts platform, a separate held-away alts read covers its alternative investments. Its drift already counts them, so their line says "not in AUM above" in place of "not in AUM/drift above".